**Configuring thinking when the model changes**

Suppose an application uses thinking with one Claude model and its developer plans to move to another. The configuration deserves a fresh check, since each model has its own handling of each value. On Claude Platform, the place where that value is set is the field named `thinking`, and its effect should be confirmed for the particular model that the application calls through the Claude API.